**`exp` as the ceiling for derived credentials**

`exp` is the expiry claim, a Unix timestamp, in the session token that Claude Code self-hosted environments place in `CLAUDE_CODE_SESSION_ACCESS_TOKEN`. When your service exchanges that token for internal credentials, use `exp` as the upper bound on their lifetime: they should expire at that time or sooner. The token's own lifetime is four hours by default and eight hours at most. Self-hosted environments are in public beta on Team and Enterprise plans.